**Does Claude tracing support split by cloud vendor?**

*I figured OTel coverage goes per cloud: one answer for Google, one for AWS, one for Microsoft. Can I file it that way?*

Filing by vendor breaks on Google Cloud, whose two offerings fall into different OpenTelemetry (OTel) groups. Claude Models on Google Cloud (Google managed) sits with Amazon Bedrock, Amazon Bedrock (bedrock-runtime) and Microsoft Foundry, where the Messages API is the only API listed. Claude Models on Google Cloud (Anthropic managed) sits with the Claude API and Claude Platform on AWS, where Managed Agents is listed alongside the Messages API. AWS splits across the two groups as well. File each offering under its full name. In both groups, every listed API can be traced on all Claude models.